# Troubleshooting: unreadable or repeated connector names in Get Connector Usage

**Applies to:** `GET /v1/organizations/analytics/connectors`, a beta analytics endpoint of the Claude API for Claude Enterprise organizations, called with a `read:analytics` API key. Its `data` array holds one `BetaAnalyticsConnectorActivity` row of metrics per connector, and the `anthropic-version` header is optional.

**Symptom: `connector_name` looks like an id.**
Some rows store an opaque connector id in that field. Show `connector_display_name` to readers instead. The API resolves it at request time from your organization's connectors, and removed connectors still resolve. You can search by the label as well, because the `connector_name` filter also matches these rows on their display name:

```bash
curl -G https://api.anthropic.com/v1/organizations/analytics/connectors \
    --data-urlencode 'date=2026-09-15' \
    --data-urlencode 'filter[]=connector_name:Team Wiki' \
    -H "Authorization: Bearer $ANTHROPIC_API_KEY"
```

**Symptom: `connector_display_name` is null.**
Three situations produce this:

1. `connector_name` is already readable, so nothing needs resolving.
2. The id cannot be resolved to one of the organization's connectors.
3. Display-name resolution is not enabled for the organization.

Falling back to `connector_name` gives every row a label in all three cases.

**Symptom: two rows share one label.**
Display names are not unique. Key your storage on `connector_name`, the stable value that the endpoint itself uses for sorting and pagination, or one row may overwrite another.

**Symptom: a connector seems to be listed twice.**
The claude.ai usage of a connector can appear under a separate row with a readable `connector_name`, while other usage of the same connector sits in a row keyed by an opaque id. Check for both rows before concluding that a connector has no claude.ai activity.